**Q: I created the OAuth app in the Claude Console, so I thought signing in with Claude was all configuration from here. Do I really have to write code for my connector?**

Yes. For signing in with Claude (beta), the step after creating the app is writing sign-in code on your authorization server, and it has two parts. First, add a Claude button; your login page needs one next to its other options. Second, handle Claude's request, the authorization request that asks for access to the person's account. It carries the extra parameter `idp_hint=claude` when the person selected **Continue with Claude**.

With both parts written, try the flow on a test server. Deploying to the authorization server that your listing uses comes in the next step, when you test the connector.